**Trigger for a Claude skill**

A trigger is a slash command or a short phrase that runs a Claude skill whenever you want it; a skill is a set of written instructions that Claude opens when a job matches. Adding a trigger is optional. Claude Academy's AI Fluency for Scientists (beta) course suggests this prompt, sent in the chat where the skill was written:

```
Give this skill a short trigger, such as a slash command or a phrase, so that I can run it whenever I want. Tell me exactly what to type.
```